**Why does the same `errored` plugin get flagged every night?**

*Our job on the Claude Enterprise Plugins API flags errored scans. One plugin keeps showing `errored` with `reason` set to `null`, and I assumed it would clear by itself.*

Waiting won't clear it while the cause remains. When `content_scan.status` is `errored` and `reason` is `null`, that result stays for as long as the compliance configuration that prevented the scan is in place.

Your job is therefore behaving as expected: a test on `errored` status will flag this plugin on each run during that time. An errored scan has no `assessment`, so a test for `warn`, `fail`, or `unknown` would not catch it, and the status test is the one that surfaces it.